**Message Batches and Claude Managed Agents: outside Linked billing**

Message Batches and Claude Managed Agents both lack support for Linked billing, the Claude Platform OAuth beta that charges an app's Claude API requests to a customer's own Claude organization. Work that runs on either one can't be placed on the customer's account, even when that customer has linked your app. Developers who need customer billing on an endpoint that doesn't have it can request the addition by contacting Anthropic support.